Screen content, a host name or a session token can end up in an exception's message, and in the Anthropic Python SDK's beta computer toolset (`computer_toolset_20260801`) that message reaches the model unredacted. Fixed phrases are therefore the right form for a desktop driver's error text. A tool failing this way does not end the run, unless the error is a `ToolsetUsageError`. The behavior is the same whether the tool lets an ordinary exception escape or deliberately raises `ToolError` from `anthropic.tools`.